Programmatic access is the recommended way for a tunnel stack, the components you run in your network, to authenticate to the Tunnels API for MCP tunnels on Claude Platform (research preview). You set up Workload Identity Federation when you create the tunnel. The stack then mints short-lived API tokens from your identity provider, fetches the tunnel token, and generates and registers a CA certificate automatically.